The MCP connector in the Claude API gained beta support for images from MCP tools on December 18, 2026. MCP stands for Model Context Protocol. The capability depends on the `mcp-client-2026-11-21` beta header, which has two effects. Claude receives the images that a tool returns, and the response includes those images in the `mcp_tool_result` block.